Client assertions for signing in with Claude (beta) are the JWTs that an identity provider issues so that your back end can authenticate your app. Keep their lifetime short and within your issuer's maximum lifetime, which is 1 hour by default. The reason is that anyone who intercepts a client assertion can use it until it expires.